**How to export a presync report with the tres-erp-rule-suggestions skill**

The TRES Finance plugin for Claude Code includes tres-erp-rule-suggestions, a skill for building ERP rules that map a crypto organization's transactions to accounting entries. Its Step 1.5 is optional but recommended. Once the organization's data has been fetched, the skill tells Claude to offer a presync report, which shows how the current rules map transactions to accounts and surfaces any gaps. The user can give a start and end date or ask for all-time.

**1. Trigger the export.** If the user agrees, Claude runs this GraphQL query:

```graphql
query {
  transaction(
    timestamp_Gte: $startDate
    timestamp_Lte: $endDate
    limit: 20
    offset: 0
    currency: "usd"
    exportName: "pre_sync_journal_<date_range>"
    exportFormat: "PRE_SYNC_JOURNAL"
    outputFormat: XLSX
    excludeSpam: true
    onlyReady: true
    applyFilterToChildren: true
    ignoreFee: false
  ) {
    __typename
  }
}
```

The two timestamp arguments carry the date range. An all-time export omits both `timestamp_Gte` and `timestamp_Lte`.

**2. Poll for completion.** Claude repeats the following query every 5 seconds, for no more than 60 attempts, with the export name filled in:

```graphql
query {
  report(name_Icontains: "<exportName>", limit: 1, ordering: "-createdAt") {
    results { id status progress link }
  }
}
```

**3. Download the file.** When `status` is `DONE`, Claude uses `curl` on the `link` URL and saves the file as `data/<org_name>/presync.xlsx`.

**4. Open the workbook.** The XLSX contains two sheets, `Chart of Accounts Summary` and `raw_data`. The skill names six key columns: `Is Well Configured?`, `COA Mapping Rule`, `Chart of Account Name`, `Line Amount Type`, `Debit` and `Credit`.